Suppose a Slack channel wants Claude to follow new instructions, or to start answering without an @-mention. With Claude Tag, a member of that channel can make either change, provided an admin has not restricted editing, and so can a channel manager assigned to the channel. The way in is the footer of any Claude reply in the channel, where the link labeled **Configure** opens settings that affect that one channel only.